Message prefilling cannot be used together with structured outputs, the Claude API feature that holds responses or tool inputs to a JSON schema through `output_config.format` or `strict: true`. Four other capabilities remain available: streaming, extended thinking, token counting and the Batches API all work with structured outputs. A request that adopts a schema can keep any of those four, but the prefill has to be removed.